Coming back to a Claude Code terminal after a break, you may find a single line describing the session up to that point. Several conditions govern it: the session needs three turns or more, the terminal must have been unfocused, and three minutes or more must have gone by since the last turn completed. It is prepared in the background while you are away and won't show up two times consecutively. This line is the session recap.